**What agentic coding means in Anthropic's guide**

Anthropic's guide on scaling agentic coding across an organization devotes its second chapter to the question "What is agentic coding?" Its answer is that agentic coding tools are AI systems that act as autonomous coding agents. The definition credits them with three capabilities: understanding context, planning approaches, and executing entire coding tasks with minimal human oversight. Anthropic sets these tools apart from traditional AI code generation and describes them as a leap beyond it.

Four example uses follow the definition. The tools can modernize legacy codebases, accelerate onboarding, automate incident response, and enable non-technical contributors. Anthropic does not offer this as a complete list, and says that these use cases "only scratch the surface of what's possible."

Legacy modernization is the first of the four examples. A legacy codebase, in this context, is an outdated system, and the guide names COBOL and SAS as two instances while leaving room for others. Its claim is that teams across industries can more easily migrate such systems to modern backends with agentic coding tools. The stated effect is on the schedule: in the guide's words, the tools help by "turning multi-year projects into months-long initiatives."